# Schema notes: storing Claude usage rows in a warehouse table

These notes map responses from the beta Usage and Cost Analytics API onto table columns.

**Period columns.** Store `starting_at` and `ending_at`. If the request set the optional `time_bucket_width` (`1m`, `1h`, or `1d`), they mark one UTC bucket. Saving the bucket width with each load helps keep minute rows from being summed with day rows.

**Dimension columns.** The `group` object carries every dimension, and a row stands for one combination of those named in `group_by[]`, which accepts five at most. A request with neither `group_by[]` nor `time_bucket_width` produces a single row totaling the range.

**Metric columns.** Rows from `/v1/organizations/analytics/usage` put their numbers in `usage`; rows from `/v1/organizations/analytics/cost` put them in `cost`.

**Nullable dimensions.** Make dimension columns nullable, and record the `group_by[]` list used, because `null` alone is ambiguous. It has three possible causes:

1. The load didn't group by that dimension.
2. The load did, but the row lacks a value. Code execution usage, for instance, has no `model`.
3. The dimension isn't relevant to the organization type. A Claude Enterprise organization sees `null` for `api_key_id`, which is Console-only, and a Claude Console organization sees `null` for `slack_channel_id`, which is Enterprise-only. Both types support `model` and `actor`.

Not every inapplicable dimension yields `null`. `rbac_group_id`, `organization_id`, `claude_project_id`, project tags, and chat and session tags return errors when the caller can't use them, so the loader must handle failed requests.

**Gaps.** Idle buckets generate no rows, so a continuous calendar has to be joined in on your side. Avoid writing zeros for the latest gaps, since that data may still be on its way.